Three links are needed to collect detailed documentation on the Haiku, Sonnet and Opus models numbered 5.5, because each model is written up separately. The Opus document sits directly under the domain, at https://www.anthropic.com/claude-opus-5-5-system-card. The other two sit under a `/document/` path, at https://www.anthropic.com/document/claude-sonnet-5-5-system-card and https://www.anthropic.com/document/claude-haiku-5-5-system-card. In that order, they are the Claude Opus 5.5 System Card, the Claude Sonnet 5.5 System Card and the Claude Haiku 5.5 System Card.